The `terraform` block in the root module declares the Anthropic Terraform provider with a source address and a version constraint:

```hcl
terraform {
  required_providers {
    anthropic = {
      source  = "anthropics/anthropic"
      version = "~> 0.3.0" # replace with the newest minor version on the Registry
    }
  }
}
```

`~> 0.3.0` is a value to update: it should be swapped for the newest minor version listed on the Terraform Registry. Because the provider is in beta, breaking changes are expected.